The Claude GitHub App is the connection between Code Review and your repository. Code Review is the Claude feature for Team and Enterprise plans that reviews GitHub pull requests, and each review reaches the repository through this app. Installing the app is part of setting up Code Review, and the person who does it is an Owner or Claude Ship admin of your Claude organization.